**Looking for a DELETE endpoint for ZDR eligibility marks**

*Raw HTTP, no SDK. I set the mark through the user profile update. What undoes it?*

The update you already use. Marking an end customer as eligible for zero data retention (ZDR) and unmarking them both go through `POST /v1/user_profiles/{id}` on the Claude API, with `platform-efs-attestation-2026-11-05` in the `anthropic-beta` header. For removal, the key's value is `null`:

```json
{"policy_attestations": {"efs_edc_20261119": null}}
```

Order matters. Stop sending the customer's requests with ZDR before you make this call, because removing the mark won't stop them for you. Skip the removal if the customer also has Enterprise Frontier Safeguards through you. After a successful removal, `policy_attestations` in the response has no `efs_edc_20261119`.